Exec form is the preferred way to write any Claude Code hook that references a path placeholder, meaning `${CLAUDE_PROJECT_DIR}`, `${CLAUDE_PLUGIN_ROOT}`, or `${CLAUDE_PLUGIN_DATA}`. The alternative, shell form, comes with a rule: wrap each placeholder in double quotes. This YAML line from a skill's frontmatter hook shows the quoting, with double quotes around the placeholder and single quotes around the whole value:

```yaml
command: '"${CLAUDE_PROJECT_DIR}"/scripts/security-check.sh'
```